A market analyst asks Claude questions about competitors and has two complaints. She wants answers that rest on current information, and she dislikes feeding whole web pages into a conversation when only a paragraph or two matters.

Tavily's listing in the Claude marketplace names both of these as uses of its connector, which gives Claude real-time web access. The first is to "ground answers in live data," meaning that a reply is based on what is retrieved from the web at that moment. The second is to "optimize token usage by extracting relevant content." Tokens are the units of text that a model reads and writes, and Tavily's stated approach is to extract the part of a page that is relevant. Both uses are Tavily's description of its own product.